Reacting to a terminated session from a Python Flask route takes four moves with Claude Managed Agents (beta) webhooks: verify the delivery, look at the event type, fetch the resource, and acknowledge with a `2xx`. Run `pip install "anthropic[webhooks]"` and `import standardwebhooks` first. Below, `client` is `anthropic.Anthropic()` and `notify_user` is your own function. A failed check raises `standardwebhooks.WebhookVerificationError` and earns a 400. The call that verifies and parses is `client.beta.webhooks.unwrap()`.

```python
try:
    event = client.beta.webhooks.unwrap(
        request.get_data(as_text=True),
        headers=dict(request.headers),
    )
except standardwebhooks.WebhookVerificationError:
    return "invalid signature", 400

if event.data.type == "session.status_terminated":
    session = client.beta.sessions.retrieve(event.data.id)
    notify_user(session)
return "", 204
```